**Fields and size limits of an `s3_object` resource**

An `s3_object` entry in the `resources` array of the beta Create Session request for Claude Managed Agents on Amazon Bedrock (`POST /anthropic/v1/sessions`) copies one S3 object into the session's sandbox. It takes `type: "s3_object"`, `mount_path`, `region` and `s3_uri`, and optionally `description` and `instructions`. An object can be up to 100 MB, and the objects of one session up to 250 MB in all, where 1 MB is 1,000,000 bytes.

```json
{
  "type": "s3_object",
  "mount_path": "/mnt/workspace/sales.csv",
  "region": "us-east-1",
  "s3_uri": "s3://my-bucket/data/sales.csv",
  "description": "Monthly sales figures"
}
```